**Checking a tunnel's certificates from the command line**

To inspect an MCP tunnel's certificates from a shell in an existing integration, send a GET request with a bearer credential and the `mcp-tunnels-2026-05-19` beta header. A version header may be included but is not required.

```bash
curl https://api.anthropic.com/v1/organizations/tunnels/$TUNNEL_ID/certificates \
    -H "Authorization: Bearer $ANTHROPIC_API_KEY" \
    -H 'anthropic-beta: mcp-tunnels-2026-05-19' \
    -H 'anthropic-version: 2026-10-21'
```

This reaches List Tunnel Certificates, the deprecated Admin API beta endpoint that will be removed after a migration window in favor of the Claude API's `/v1/tunnels`.